An Amazon Bedrock project is what the Anthropic Terraform provider's `workspace_id` identifies when the provider block targets Claude Managed Agents on Amazon Bedrock. Three kinds of objects can be managed there, each through a Bedrock-specific beta resource. For an agent, declare `anthropic_beta_bedrock_agent`. A memory store is an `anthropic_beta_bedrock_memory_store`, and a single memory is an `anthropic_beta_bedrock_memory`. The data sources of those three resources are available on the platform as well.